A kidney researcher has an annotated single-cell atlas, already trimmed to the genes it shares with her slide. She needs starting settings for the model that learns from the atlas, and a way to look at how training went.

That model is CondSCVI (conditional scVI), the reference model that the DestVI deconvolution workflow requires. The scvi-tools skill in Anthropic's bio-research plugin registers the reference with its `counts` layer and `cell_type` labels, creates the model with `n_latent=20`, trains it with `max_epochs=200`, and plots the `elbo_train` entry of the training history:

```python
scvi.model.CondSCVI.setup_anndata(
    adata_sc,
    layer="counts",
    labels_key="cell_type"
)

sc_model = scvi.model.CondSCVI(
    adata_sc,
    n_latent=20
)

sc_model.train(max_epochs=200)
sc_model.history['elbo_train'].plot()
```

In this code `adata_sc` is her single-cell AnnData object. She keeps `sc_model`, because the next step builds DestVI from it.